**What's the mechanism for handing Claude a PDF? Is there a separate endpoint?**

You use the regular Messages API. The PDF goes into a message as a content block of type `document`, and that block has a `source` saying where the PDF comes from. Three kinds of source exist: a URL, base64-encoded data, or a `file_id` from a Files API upload.

Which kinds you can use is decided by your platform. Amazon Bedrock (including bedrock-runtime) and Claude Models on Google Cloud (Google managed) take base64 only, for example, and Microsoft Foundry needs a Hosted on Anthropic deployment for `file_id`. A URL block looks like this:

```json
{
  "type": "document",
  "source": {
    "type": "url",
    "url": "https://assets.anthropic.com/m/1cd9d098ac3e6467/original/Claude-3-Model-Card-October-Addendum.pdf"
  }
}
```